**Q: I'm new to IT admin work and keep seeing "Claude Desktop on third-party (3P)" in Anthropic's changelog. What does the third-party part actually mean?**

It refers to where model inference goes, meaning the step in which the model processes a request and produces a response. Claude Desktop on third-party (3P) sends that inference through a provider that the organization configures. Anthropic described it that way in its Sep 10, 2026 changelog entry on session retention, a feature for organizations running Claude Desktop on 3P that lets admins choose how many days idle chat, Cowork and Code sessions stay on people's devices before they are deleted.